Round 6 of tuning a Claude-powered food-truck menu writer came back lower than round 5, and the run also took far longer than usual. The developer is about to log the change as a failure and revert it.

Checking `errors.jsonl` comes first. In eval hill-climbing (changing a Claude-powered app each round and re-scoring it on a fixed eval), that file holds the round's infrastructure health: retries, timeouts and served-model mismatches. Suppose the baseline, the app's starting version, logged almost nothing there, while round 6 logged dozens of timeouts. A round whose error profile differs grossly from the baseline's is not a comparable data point, so its score should not decide whether the change is kept. The developer voids round 6, runs it again, and judges the change on the rerun once its error profile resembles the baseline's.